Optimistic concurrency on UpdateAgent (`POST /v1/agents/{agent_id}`) in the Claude Managed Agents beta is controlled by the `version` field. The caller states which version of the agent it expects to be changing, using a value of 1 or higher. When that value does not match, the API answers with HTTP 409. A guarded request includes the field next to the configuration changes:

```json
{"version": 3}
```

The guard applies only when `version` is sent, since the field is optional.